**Q: I've been paying for Claude Pro on my work email, and now my employer has a Team plan. Do I lose my own account when I join?**

Only if you choose to. Anyone with a Free, Pro, Max or Ultra account on the same email address as the Team or Enterprise organization they're joining has two options:

- **Keep both accounts.** Your personal account stays active, and you switch between it and the organization account from your account menu.
- **Use your organization only.** You pick "Bring what you can" or "Start fresh" (nothing moves). Your personal account then closes and will be deleted, per Anthropic's data retention practices.

Even "Bring what you can" leaves some things behind, such as custom skills, Claude Docs and connected apps.